Should a support ticket classifier use traditional machine learning or a large language model (LLM)? A developer can check the project's circumstances. On the data side, labeled examples may be scarce, the text may be complex and unstructured, and tickets may need handling in several languages without separate models. On the rules side, categories may evolve and may depend on semantic understanding. On the outcome side, the team may need decisions explained and may want better handling of edge cases and ambiguous tickets. These are the seven key indicators for choosing an LLM such as Claude.